**Q: I've built with Claude for a while and mostly want the tool material. How deep does the Claude Academy course for Vertex AI go, and is there a test on it?**

The "Tool use with Claude" section of "Claude with Google Cloud's Vertex AI" on Claude Academy covers the mechanics first: tool functions, tool schemas, handling message blocks and sending tool results. Next come multi-turn conversations with tools and using multiple tools. The later lessons deal with the batch tool, tools for structured data, the text edit tool and the web search tool. There is a test: right after the web search tool lesson comes "Quiz on tool use with Claude", listed at 5 minutes and numbered Quiz 4 of 9.